One combined state object for all rooms of a Zoom meeting is what the backend produces in the cross-room sync example of the Zoom plugin for Claude. It looks up the rooms that share a `parentUUID`, the UUID of the original meeting, then runs `reduce` from an empty object and spreads each `room.state` into the accumulator. The aggregated object is served by the GET route `/api/meeting/:parentUUID/state`.

```javascript
const rooms = await db.find({ parentUUID: req.params.parentUUID });
const aggregated = rooms.reduce((acc, room) => {
  // Merge state from all rooms
  return { ...acc, ...room.state };
}, {});
res.json(aggregated);
```